**I added the Salesforce marketplace for Claude Desktop and expected the plugin to land on everyone's machine. It didn't. Can I just flip on auto-install?**

What you saw is the normal result. With the ref `claude-prod-ga` and no installation preference, the marketplace stays **available**, and every user installs the Salesforce plugin once. This holds whether you added it in the Enterprise Admin Console or through MDM or a bootstrap server.

Installing on every device without user action takes two changes to the marketplace entry. Set the installation preference to `auto_install`, and replace the ref with a full 40-character commit SHA. The SHA is required, so changing only the preference while keeping `claude-prod-ga` as the ref is not enough.